If the instance metadata service on AWS has moved, the self-hosted Agent Proxy for Claude Code can be pointed to its new location. Write the location as a URL that begins with `http://` or `https://` and uses an IP address as the host, since host names are refused. Traffic from sessions isn't forwarded to that address. The URL belongs in `AWS_EC2_METADATA_SERVICE_ENDPOINT`, which is unset by default.

```bash
export AWS_EC2_METADATA_SERVICE_ENDPOINT="https://<ip-address>"
```